**Worked example: preparing a Reddit ad test with Reddit Ads Optimizer – Automations.app**

Suppose a small company that sells houseplants wants to run a paid ad on Reddit and has added the Reddit Ads Optimizer – Automations.app plugin to Claude. The plugin's marketplace listing says that its read-only skills audit Reddit Ads, review community and keyword targeting, draft transparent Reddit ad creative, and diagnose Reddit Pixel, Conversions API, attribution, CPA and budget pacing. Here is one way the company's marketer could use three of those skills; the order is the marketer's own choice.

1. **Set the goal and the test.** The marketer begins with `reddit-ads-objectives-experiments`, whose job is to pick a Reddit Ads objective that can be measured and to draft a comparison that varies one thing. For the plant seller, the single variable might be the headline.

2. **Check both headlines against policy.** With two versions of the copy written, the marketer turns to `reddit-ads-ads-policy`. That skill measures Reddit paid ad copy, claims, audience context and disclosures against official policy, so a line such as "survives any apartment" is the kind of claim that falls within its review.

3. **Inspect the destination.** Finally, `reddit-ads-landing-page` reviews the mobile page that the ad points to. It examines promise match, here whether the page reflects what the headline offered, and conversion friction, meaning obstacles between arriving and buying.

If results later need explaining, the diagnostic work that the listing names, covering Reddit Pixel, Conversions API, attribution, CPA and budget pacing, belongs to the same plugin.